How long a Zoom Probe SDK probe lasts, and what its connect timeout is, are left to the developer's product policy. The Zoom plugin in anthropics/knowledge-work-plugins records both settings in milliseconds through optional `.env` keys in its probe-sdk skill reference. The duration, whose defaults align with SDK guidance, uses the first key below, and the connect timeout uses the second:

```
PROBE_DURATION_MS
PROBE_CONNECT_TIMEOUT_MS
```